Installation of the Anthropic Rust SDK (beta), the library for calling the Claude API from Rust, is two Cargo commands run in the project. The first adds the SDK itself, and the second adds the Tokio runtime with its `macros` and `rt-multi-thread` features turned on:

```bash
cargo add anthropic
cargo add tokio --features macros,rt-multi-thread
```

The toolchain has to be Rust 1.94.1 or later. Anthropic's code samples for this SDK are written for the latest stable version of Rust.